**Confirming that a required plugin file is present**

A Claude Code plugin command that depends on a file inside its plugin can confirm the file's presence with a short shell test that answers "YES" or "NO":

```markdown
Check exists: !`test -f ${CLAUDE_PLUGIN_ROOT}/path/file && echo "YES" || echo "NO"`
```

In this line `path/file` stands for the needed file's location relative to the plugin root, which `${CLAUDE_PLUGIN_ROOT}` supplies. Anthropic's command-development skill, shipped in the plugin-dev plugin, calls this check the resource validation pattern.